# Who Can Read a Claude Enterprise Directory: The Access Model

Access to the directory part of the Claude Compliance API depends on three things: the type of key, the scopes on that key, and the place in the organization tree that the key covers.

The directory endpoints describe how a Claude Enterprise organization is built. They return its linked organizations, the users in each, the roles each one defines, and its groups with their members. A group is either a role-based access control (RBAC) group or one provisioned through SCIM (System for Cross-domain Identity Management).

**Key type.** These endpoints, and the settings endpoint beside them, accept only a Compliance Access Key (`sk-ant-api01-...`). The key is created in claude.ai. A parent organization enrolled in Centralized Management creates it at admin.claude.com. Each request carries the key in `x-api-key` and sets `anthropic-version: 2026-10-21`.

**Scopes.** A scope is a permission attached to the key, and two of them divide the endpoints:

| Scope | Endpoints |
| --- | --- |
| `read:compliance_user_data` | Users, user preferences, group members |
| `read:compliance_org_data` | The remaining directory and settings endpoints |

Enumerating a directory touches both rows, so a key meant for that job should be created with both scopes.

**Reach.** When a Compliance Access Key covers the parent organization, it returns data from every linked organization underneath. One key therefore serves the whole tree, whether the task is seeding an eDiscovery user list, feeding a reporting dashboard, or reconciling group membership against an external system of record.